**Looking up fallback targets from code**

*Can my deploy script validate our fallback config against Claude Sonnet 5.6 automatically? Where does the permitted list live?*

It lives on the model object in the Claude API, in a field named `allowed_fallback_models`. Retrieve the model you plan to request:

```text
GET /v1/models/claude-sonnet-5-6
```

Send the `server-side-fallback` beta on that call, for example `server-side-fallback-2026-07-01`, to see the field. Then compare each entry of your `fallbacks` list (the models the API retries a refused request on) with what comes back. An entry that names a model outside the list, the requested model itself, or a model you can't access gets a 400 `invalid_request_error` saying it "is not a valid fallback target."